**Q: Our sandbox image starts with `ant beta:worker run`, and now we want it to serve custom tools. Do we stay on the CLI entrypoint?**

Switch to an SDK entrypoint. For Claude Managed Agents (beta) self-hosted sandboxes, two needs call for replacing `ant beta:worker run`: serving custom tools, and using memory sync settings other than the defaults. The new entrypoint is a program that constructs `EnvironmentWorker` and calls its handler, named `handle_item()` in Python, `handleItem()` in TypeScript and `HandleItem()` in Go. The handler reads the same `ANTHROPIC_*` variables that a spawn script forwards to the container. Its client needs no credential, since the worker authenticates with the work item's secret, which Anthropic issues for the session.